# Worked Example: YUV Plane Offsets in the Zoom GTK Quickstart

`videosdk-linux-gtk-quickstart` is the Linux GTK sample described in the partner-built Zoom plugin of `anthropics/knowledge-work-plugins`. It builds `SkeletonDemo`, whose main entry and GTK UI live in `zoom_v-sdk_linux_bot.cpp`. `PreviewVideoHandler` is responsible for self video and `RemoteVideoRawDataHandler` for remote video. `VideoDisplayBridge` connects the SDK to the renderer, and `VideoRenderer` does the SDL2 drawing that this example examines.

`VideoRenderer` holds three members: an `SDL_Window`, an `SDL_Renderer` and an `SDL_Texture`. Its `renderFrame` method receives one buffer, `yuvData`, containing the Y, U and V planes. SDL takes care of color conversion, so the method only states where each plane starts and what its pitch is.

```cpp
void VideoRenderer::renderFrame(const unsigned char* yuvData, int width, int height) {
    SDL_UpdateYUVTexture(m_texture, nullptr,
        yuvData,                           // Y plane
        width,                             // Y pitch
        yuvData + width * height,          // U plane
        width / 2,                         // U pitch
        yuvData + width * height * 5/4,    // V plane
        width / 2);                        // V pitch
    
    SDL_RenderClear(m_renderer);
    SDL_RenderCopy(m_renderer, m_texture, nullptr, nullptr);
    SDL_RenderPresent(m_renderer);
}
```

Suppose a frame has `width` 640 and `height` 480, so `width * height` equals 307,200.

| Plane | Start expression | Offset | Pitch expression | Pitch |
|---|---|---|---|---|
| Y | `yuvData` | 0 | `width` | 640 |
| U | `yuvData + width * height` | 307,200 | `width / 2` | 320 |
| V | `yuvData + width * height * 5/4` | 384,000 | `width / 2` | 320 |

After the texture holds the new frame, `SDL_RenderClear` clears the renderer, `SDL_RenderCopy` copies the texture to it, and `SDL_RenderPresent` shows the result.